### After the user says yes, who runs the tool?

The client does. Once a person approves a paused custom tool call in Claude Managed Agents, the application has three steps left, in a fixed order: tell the session that the call is approved, execute the tool in its own code, and deliver the output. The first step is a `user.tool_confirmation` event whose `result` is `"allow"`, and the last is a `user.custom_tool_result` event. This sequence applies to `agent.custom_tool_use` events with `evaluated_permission == "ask"`, and in Python both events go through `client.beta.sessions.events.send`. Approving every paused call automatically is wrong; an unattended run should answer `deny`.